**"Host needs the OpenSSH client" (Claude Desktop)**

This SSH remote session error means that Claude Desktop's built-in client made the connection, while the host requires the device's OpenSSH client. The card states the cause. Examples include:

* "Claude's built-in SSH can't connect through a jump host (ProxyJump)"
* `<host> needs a jump host, which Claude can't use here`
* `Claude can't check <host>'s key here`

If the title of the card names a step, follow that step.